**Three reasons an RTMS webhook may not arrive**

A meeting that has not started, a meeting without RTMS enabled, and an unreachable webhook endpoint are the three possible causes that the partner-built Zoom plugin for Claude names when a Real-Time Media Streams (RTMS) bot never receives `meeting.rtms_started`. In its RTMS bot example they appear in an error raised after `webhook_wait_timeout_ms` milliseconds, which rejects a pending Promise. If the webhook comes in time, the timer is cleared and the Promise resolves with the connection details. The function that does this is `waitForRTMSWebhook(meetingUuid)`.

```javascript
const rtmsInfo = await waitForRTMSWebhook(MEETING_UUID);
await connectToRTMS(rtmsInfo);
```